Imagine a Go function that summarizes issues with the Claude API and should own the resulting OpenTelemetry spans. It opens a span of its own, arranges for the span to close with `defer span.End()`, and gives the newly returned context to the Anthropic Go SDK. The SDK span then nests inside the function's span. Opening the span is the job of the tracer's `Start` method:

```go
ctx, span := otel.Tracer("my-service").Start(ctx, "summarize_issues")
defer span.End()
// ... pass this ctx to the SDK call ...
```